A `tool_use` block is the form in which Claude 4 and later models call the Claude API memory tool. It has an `id`, a `name` set to `"memory"`, and an `input` object. In a `view` call such as this one, `input` contains `command` and `path`:

```json
{
  "type": "tool_use",
  "id": "toolu_01D5E6F7G8H9I0J1K2L3M4N5",
  "name": "memory",
  "input": {
    "command": "view",
    "path": "/memories/customer_service_guidelines.xml"
  }
}
```

This request asks the application for the contents of one stored file.